**The self-hosted Agent Proxy won't start after a secrets file change**

A secrets file that fails to parse keeps Claude Code's self-hosted Agent Proxy from starting. The risk grows with time, because runners that are already running can end during a long outage. To recover, search the proxy's log for a line containing `secret config:`, correct the file, and restart. To catch the problem early, verify the proxy immediately after each restart, or in Kubernetes once the rollout has finished. The sign that it started is a 200 response from `/readyz`.